A string passed as `file:` to `$client->files->upload()` becomes the body of the new Claude Files API file. The Anthropic PHP SDK (0.43.0 or later) does not open that string as a path, even when it looks like a file name. Reading a real file from disk requires `FileParam::fromResource()` around an `fopen()` handle.

```php
use Anthropic\Core\FileParam;

// Uploads the text "upload_me.txt" as the contents
$client->files->upload(file: 'upload_me.txt');

// Uploads the file stored on disk
$client->files->upload(
    file: FileParam::fromResource(fopen('upload_me.txt', 'r'), contentType: 'text/plain'),
);
```